The owner of a fitness studio wants to know where each trainer's hourly rate and take-home amount might turn up in the documents Claude prepares, since she asks for everything from payroll help to hiring summaries. Anthropic's small-business plugin answers this in its shared personal-data file, small-business/shared/personal-data.md. Per-person pay, meaning rate, hours, gross, net and deductions, appears only in payroll and tax outputs. The file names them by skill: `payroll-prep`, `plan-payroll`, `tax-season-organizer`, and the journal lines in `month-end-prep`. It never appears in a brief, a pulse, a hiring output or a customer-facing draft. She can see a trainer's net pay in a `payroll-prep` output, while a hiring output for a new trainer position will not show it.